An update to a Claude Tag Bundle's plugins has two effects on Claude's Slack sessions. First, added plugins run code, since their hooks and MCP servers execute in the sessions that use the Bundle. Second, work can be interrupted, because the update may end a running session in a channel using the Bundle and start a new one in its place. These effects apply to the beta Claude Tag API, which only Claude Enterprise organizations can use.